**Worked example: an engraved keyring shop using Variations & Personalization for Etsy**

Consider an imagined Etsy seller of engraved keyrings, sold in several sizes and colours with a name chosen by the buyer. The example shows where four skills of the Claude plugin Variations & Personalization for Etsy would fit.

The seller begins with many sizes, colours and custom choices, which is the situation plan-options is for. That skill plans the setup by deciding which choices should be variations (options such as size or colour, with a price and stock per combination), which should be personalization (a field the buyer completes) and which deserve a separate listing.

Suppose the name ends up as personalization. The add-personalization skill, intended for cases such as custom, engraved or printed items, sets it up in one of three forms: a text field, a dropdown or a photo upload. A text field suits a name. The skill adds clear instructions, and an extra price is optional.

Some weeks later the seller wants the largest size to cost more and has restocked one colour. Both requests go to change-option-prices, which alters the price or stock of variations for a single option, a single combination or the whole grid. The same skill handles turning off a sold-out option.

Finally the seller asks for a review of the options, and check-options takes that request. It checks variations and personalization alike, looking for mistakes such as sold-out options, odd prices, confusing names or unclear instructions. For this shop, the review would take in the size and colour options as well as the wording on the name field.